Installing a project's dependencies calls for understanding how the project is configured and then running the installation commands that suit it. The first part comes from reading project files, and the second from the command-running tool `bash`. That is how Claude Code handles the job, according to the Claude Academy course on Claude with Google Cloud's Vertex AI, since its tool set is generic and contains nothing like a dedicated "Install Dependencies" tool.